Claude Haiku 4.5 is a legacy Claude model, released on October 15, 2025, that is still active and available. Its retirement will come not sooner than October 15, 2026, a date that marks the earliest possible retirement and not a fixed shutdown day. Developers who use it should consider migrating to Claude Haiku 5.5, the current Haiku model. A migration guide at https://platform.claude.com/docs/en/models/haiku-5-5/migration-guide describes what changes in that move.